`tools=[]` in an `AgentDefinition` gives a sub-agent an empty tool list. Anthropic's Agent SDK workshop (anthropics/agent-sdk-workshop, Python) uses it for a sub-agent, meaning a specialist that the main agent delegates to, that works from its prompt alone. The workshop's translator example includes this line:

```python
tools=[],  # translator works from the prompt, no tools needed
```